A deploy may take a long time, yet the client wants to send another message and go on reading events during it. Starting the tool on its own thread achieves that in Python:

```python
threading.Thread(target=deploy, args=(event.id, event.input)).start()
```

The `deploy` function is client code that performs the work and returns a result to the session. The cue for this line, in a Claude Managed Agents (beta) session with async tools, is the `agent.custom_tool_use` event, which the stream emits with `name`, `id` and `input` when the agent calls a custom tool. Starting without a permission check is meant only for `always_allow` tools.